**How to Read a Local Session with the Claude Compliance API**

Three GET endpoints in the Claude Compliance API deal with local sessions, one of the two session kinds under `/v1/compliance/apps/sessions` (the other kind is remote sessions). They lead from a list of sessions to a single session and then to its transcript.

**Step 1: list the sessions.**

```
GET /v1/compliance/apps/sessions/local
```

The result covers local sessions across the organizations that your API key may read.

**Step 2: retrieve the session you want.** Put the session's identifier in place of `{local_session_id}`.

```
GET /v1/compliance/apps/sessions/local/{local_session_id}
```

This call retrieves one local session.

**Step 3: read its transcript.** Append `/messages` to the same path.

```
GET /v1/compliance/apps/sessions/local/{local_session_id}/messages
```

The messages endpoint reads the transcript of that one local session. Its default order is oldest-first, so the earliest message comes at the start and the conversation reads in the sequence in which it happened.

Steps 2 and 3 share the `local_session_id` path parameter and differ only in the `/messages` suffix: without it you retrieve the session, and with it you read the transcript. None of these steps changes the HTTP method, since all five Sessions endpoints of the Compliance API, these three local ones and the two remote ones, use GET.